When an identifier exposes its parts, as `cart_user42_2026-03-11` does, clients are tempted to parse it and models to guess it. A string like `bsk_a1b2c3` offers no such invitation. For that reason SEP-2567, the MCP (Model Context Protocol) proposal created on 2026-03-11 that removes protocol sessions, advises servers to mint opaque state handles, meaning the IDs that tools return and later tools take as arguments. Opacity is guidance in that proposal, not a protocol requirement.